**New to this. How do I actually get the single agent loop kit working on my own agent?**

Clone Anthropic's repository and copy its `skill` folder into the repo that holds your agent, under `.claude/skills/single-agent-loop`:

```bash
git clone https://github.com/anthropics/single-agent-loop-kit
cp -r single-agent-loop-kit/skill <your repo>/.claude/skills/single-agent-loop
```

Replace `<your repo>` with the path to your agent repo. Next, open Claude Code in that agent repo and say: `Run the single-agent-loop skill.` The skill begins with an audit of your subagents, the specialist agents behind your router or orchestrator, and stops to show you a verdict for each one so you can correct anything it got wrong.